No latency change to a Claude API workload is kept off the test list because of the quality bar; the bar's only job is deciding which results are kept. For that job it needs a number, taken from the user's choice or from the default, plus a stated way to pass, such as the interval over eval tasks having its lower end at or above that number. A measured latency search writes both down as rule 2.